**Unlink from this workspace (Claude Git providers page)**

**Unlink from this workspace** is an option in a GitHub organization's row menu on the Git providers page (claude.ai/admin-settings/source-control, Team and Enterprise plans). An Owner selects it to end the link between that GitHub organization and the Claude organization. It doesn't uninstall the Claude GitHub App. To keep the organization from being linked again, the Owner either limits which accounts can be linked or uninstalls the app from the organization on GitHub.